**Why a scripted plugin prune removed nothing**

A script or pipeline may print a list of orphaned Claude Code plugin dependencies followed by ``Not a TTY — run `claude plugin prune -y` to remove.`` and leave everything installed. This happens when either stdin or stdout isn't attached to a terminal and no approval flag was given. One non-terminal stream is enough to trigger it. The fix is to pass `-y` (or `--yes`), which skips the confirmation prompt:

```bash
claude plugin prune --yes
```